# How to set up a workstation to call Claude from the terminal

A developer with a new laptop can reach the Claude API without writing a program. The tool for this is `ant`, the Claude Platform command-line interface (CLI).

**1. Install the CLI.** One shell command fetches and runs the installer:

```bash
curl -fsSL https://platform.claude.com/install/ant.sh | sh
```

Releases of the tool are listed on GitHub in the `anthropics/anthropic-cli` repository.

**2. Pick the credential that matches the machine.** Claude Platform ties the choice of credential to the place where code runs. A laptop is the developer's own machine, so the method here is signing in with the CLI. A different method applies once the same code moves to continuous integration (CI) or to a server that has an identity provider: those environments use Workload Identity Federation.

**3. Hold off on creating a key.** A Developer API key is for the situations that neither of those two methods covers. A tool that needs a key is one such situation. A workstation where CLI sign-in works is not.

**4. Send a message.** The `ant messages create` command makes a Messages API request. This one goes to Claude Opus 5.6:

```bash
ant messages create \
  --model claude-opus-5-6 \
  --max-tokens 1024 \
  --message '{role: user, content: "Hello, Claude"}'
```

Three flags carry the request. `--model` takes the model ID, `--max-tokens` takes a number (1024 here), and `--message` takes one message with a `role` and its `content`, wrapped in single quotes for the shell.